**A skill that loads but has lost its limit**

After a quick edit to a data migration skill, a platform engineer sees that it still loads in Claude Code and assumes the file is fine. The edit left an unclosed quote in the description. The skill's `SKILL.md` also has a line meant to keep Claude from starting the migration on its own.

Loading doesn't prove the settings are in force. If the YAML between the `---` markers of a Claude Code skill's `SKILL.md` is invalid, the skill can still load without limits such as `disable-model-invocation`, the field that prevents Claude from triggering a skill automatically. She closes the quote so that the frontmatter is valid YAML again:

```yaml
---
name: migrate
description: "Run the data migration"
disable-model-invocation: true
---
```

For any skill that relies on such a limit, she checks that the YAML is valid after each edit.